**Design note: one IAM role per customer workspace on Claude Platform on AWS**

Each customer of our application gets a workspace on Claude Platform on AWS and an IAM role restricted to it. The role's policy has two statements:

```json
{
  "Version": "2012-10-17",
  "Statement": [
    {
      "Effect": "Allow",
      "Action": "aws-external-anthropic:*",
      "Resource": "arn:aws:aws-external-anthropic:us-west-2:123456789012:workspace/wrkspc_01AbCdEf23GhIj"
    },
    {
      "Effect": "Allow",
      "Action": "aws-external-anthropic:CallWithBearerToken",
      "Resource": "*"
    }
  ]
}
```

**Why there are two statements.** The first allows every action against the customer's workspace ARN. The second lets the role authenticate with an API key. `CallWithBearerToken` has no route and is not tied to a workspace ARN, so the first statement cannot supply it. Roles that authenticate only through AWS SigV4 drop the second statement.

**What the ARN removes.** The wildcard textually matches account-scoped actions, but the workspace constraint silently filters them out. `CreateWorkspace`, `ListWorkspaces`, the encryption key actions, and the account-scoped telemetry destination actions all fall in that group.

**What the role can still change.** Through `UpdateWorkspace`, it can attach an encryption key that is already registered to its own workspace. If it has a telemetry destination's ID, it can add its workspace to that destination or take the workspace off it.

**Console access.** A principal needs the `AssumeConsole` action to open the Claude Console. That action also does not bind to a workspace ARN, so neither statement grants it, and a role confined to one workspace should not have it. Other principals get it from `AnthropicFullAccess` (through `aws-external-anthropic:*`), from `AnthropicLimitedAccess` (only under a condition), or from a custom policy granting `aws-external-anthropic:AssumeConsole`.